**I'm new to Cowork and haven't picked a working folder yet. If I generate brand guidelines with Brand Voice now, what happens to them?**

They won't be written to a file. In Tribe AI's Brand Voice plugin, the guideline-generation skill (the instructions Claude uses to build brand voice guidelines from your materials) normally saves to `.claude/brand-voice-guidelines.md` inside your working folder. When no working folder is set, the skill tells Claude to skip the file save. It also tells Claude to let you know that the guidelines will only be available in the current conversation.